`TRES Finance MCP` is the server that handles every call made by the `tres-tx-story` skill, the transaction-explaining skill in the TRES Finance plugin for Claude Code. Its URL is `https://ai.tres.finance/mcp`. The skill's workflow opens with an authentication step against this server: Claude calls `get_viewer`, passing no arguments, to verify the session before it goes on to fetch the transaction by its hash.